Anthropic's "Cowork for Nonprofits" webinar lists, among the things attendees will learn, when to hand a job to Cowork instead of chatting with Claude. The same topic includes the kinds of nonprofit work that Cowork is suited for. Cowork, in Anthropic's description, is Claude that takes a described job and its source material and returns a finished output.